**A fallback model rejects a copied request**

A warehouse inventory agent runs on Claude Sonnet 5.5 with up-front thinking turned off through `thinking: {"type": "between_tools"}`. The developer adds a fallback that resends the same Claude API request body to a different Claude model. Each fallback call fails with a 400 `invalid_request_error` that begins:

```text
"thinking.type.between_tools" is not supported for this model.
```

The `between_tools` value works only on Claude Sonnet 5.5. Any other model returns this error, so the setting can't travel with a copied request.

The fallback path has two ways out. It can omit the `thinking` field (written `Thinking` in the C# and Go SDKs), or it can send a thinking value that the fallback model accepts. If the fallback model has thinking always on and the developer wants as little thinking as possible, setting the effort level, `output_config.effort`, to `low` does that.